Checking how close `speed: "fast"` traffic is to its ceiling on the Claude API involves two places. The Claude Console's Rate limits page (`platform.claude.com/spending/rate-limits`) shows an organization's fast mode rate limits. Usage against those limits can be followed in code by reading API responses, where the relevant headers match the pattern `anthropic-fast-*`.